The 500-skill cap in Claude Managed Agents (beta) belongs to the session rather than to each agent. Skills are reusable packages of file-based expertise, and the platform counts the deduplicated set of them across every agent in the session. In a multiagent session, a skill such as `xlsx` that several agents have attached adds one to the total, however many agents share it.